The beta period of search result content blocks ended on August 8, 2025, for two platforms: the Claude API and Vertex AI. The feature provides natural citations with proper source attribution for RAG (retrieval-augmented generation) applications. Leaving beta meant that the header `search-results-2025-06-09` was no longer required on those platforms. Amazon Bedrock availability with no beta header came later, on November 21, 2025.